# A keep-or-revert ledger for Claude API cost changes

A ledger with one row per lever (a single cost-cutting change) is a convenient record of Claude API cost optimization. The figures below are invented, for a ticket-classification service whose baseline is $0.100 per task at a 90% pass rate. The team expected the most savings from a cheaper model, then from lower effort, prompt caching and shorter outputs.

| Order | Lever | Compared with | Cost per task | Pass rate | Decision |
|---|---|---|---|---|---|
| 1 | Prompt caching | Baseline | $0.080 | 90% | Keep |
| 2 | Shorter outputs | Row 1 | $0.072 | 90% | Keep |
| 3 | Lower effort | Row 2 | $0.055 | 81% | Revert |
| 4 | Cheaper model | Row 2 | pending | pending | pending |

The top-ranked lever sits in the last row. Expected savings decide which levers get a row and where eval money goes. The sequence is set separately: free wins (changes that cut spend without lowering quality) come first, effort and budgets next, and the model last.

Only row 1 looks back at the baseline. Each later row faces the most recent configuration that survived, so row 4 is compared with row 2 rather than the reverted row 3. Every row is its own diff, which keeps effects attributable and makes a revert clean.

Row 3 was cheaper and still failed. Cost per task and pass rate are read as a pair, on the eval covering the traffic class that the lever touches, over repeated trials. A saving paid for with accuracy is not an optimization, so it is undone and the reason is written down.

Row 1 was measured warm: requests went out one after another, and counting began at the second. On a cold cache the 1.25x cache writes dominate, and caching reads as a regression.